To judge how a company is governed, the research records what percentage of it insiders own, how executive compensation is structured, who the key board members are and what backgrounds they have, and how the board is composed and how independent it is. These checks make up the governance assessment, the last part of Step 3, Management Research, in the company research task of the initiating-coverage skill from Anthropic's anthropics/financial-services repository.